**Q: We use Okta for everything. Can our people sign in to Claude with it, or is that an Enterprise-only thing?**

It isn't limited to Enterprise. Single sign-on (SSO) with Okta as the identity provider works for Claude Team plans, Claude Enterprise plans, and Console organizations, which are the ones managed at platform.claude.com. Console has one extra condition: the organization must have a parent organization before Okta SSO can be set up. If you're on a Team or Enterprise plan, that parent organization requirement doesn't apply to you. Before enabling SSO for a Console organization, read the Claude Help Center article "Important considerations before enabling SSO," which covers the parent organization requirements.